**Showing Claude a file without vouching for it**

Sometimes Claude has to see a file that other people can edit and that the user wouldn't expect it to trust. One approach in the Claude API is to direct Claude to open the file with a tool, quoting none of its contents. In the other, the application waits for the next user message and supplies both halves of a tool exchange: a `tool_use` block in an `assistant` message, then the text in a `tool_result` block of a `user` message. This is called writing the tool call yourself.